Ana is a freelance data analyst with several add-ons installed in Claude Code on her personal laptop. One of them needs to act before the others, and she has been reinstalling them in different sequences hoping to change the order.

The add-ons are mods, plugins that run code inside Claude Code, and she can order her own by listing their ids in `prependPlugins` or `appendPlugins` in `~/.claude/settings.json`. An id is the plugin's name, `@`, and the marketplace's name.

Two conditions must both hold. The machine has no managed settings or `managed-mcp.json` file, and the session's credential isn't a Team or Enterprise `/login`. On a client's managed computer, or signed in through such a login, Claude Code ignores both keys in user settings. Her lists also neither add nor remove the built-in guard, the policy mod that Claude Code loads ahead of users' mods.